`DeploymentNotFound` is an error that the Claude Code CLI can return on Microsoft Foundry. It can mean that the model name Claude Code sent doesn't match any deployment in the Microsoft Foundry resource. A deployment is a Claude model set up in that resource under a name chosen when it is created. The mismatch is resolved by setting or pinning the model to the name of an existing deployment, or by creating the deployment that is missing.